**Thirty seconds and sixty seconds: timeouts in the reference tunnel stack**

Two timeouts appear in the reference configs for a Claude Enterprise MCP tunnel on Docker Compose. The 30-second one is the proxy's `shutdown_timeout: 30s`, and the 60-second one is the tunnel client's `drain_timeout: 60s`. The Compose file gives each service a longer `stop_grace_period`, 35s and 70s. The client connects to `http://mcp-proxy:8080`, set in `proxy.url` together with `allow_non_loopback: true`, which matches the proxy's `listen_addr: ":8080"`. For TLS, the proxy serves `/data/tls.crt` and `/data/tls.key`, set in `tls.cert_file` and `tls.key_file`.